**What `!fork` gives each Slack channel**

Claude Tag's `!fork` command, used on a Slack bug thread with the fix prompt placed in the fork, serves two audiences. The team that owns the code sees the work as it happens, because the fork is in their channel. The original thread gets a link to follow. A message that begins `@Claude !fork #data-platform` sends the thread to `#data-platform`. Both channels have to be public, with you and Claude both present in the target.